Before writing a script that looks up Plugins by ID through the Claude API, check what type of organization it will run against. A Claude Platform (Claude Console) organization cannot make this lookup, and neither can an organization where HIPAA readiness is turned on. Only a Claude Enterprise organization without HIPAA readiness qualifies. The rule comes from the availability of the Plugins API, to which the Get Plugin endpoint, `GET /v1/organizations/plugins/{plugin_id}`, belongs.